**anthropics/claude-ai-mcp**

The GitHub repository anthropics/claude-ai-mcp carries the title "Claude.ai MCP Integration". It describes itself as the communication hub for MCP integration in Claude.ai, where MCP stands for Model Context Protocol. The repository has two uses. People follow it to stay updated on technical changes, and they go to it to report bugs or to request features connected with MCP in Claude.ai.